A reliability technician has been asked to connect the plant's maintenance software and needs to know who must be involved and where the keys go. The Claude for Manufacturing plugin's known-systems reference describes adding the Limble CMMS vendor MCP (Model Context Protocol) server at `https://mcp.limblecmms.com/mcp`.

A Limble Super User generates an API key at Settings → Configuration → API Keys. The secret is shown once. The client ID and secret are sent as the `Limble-Client-ID` and `Limble-Client-Secret` headers, and they are set as `LIMBLE_CLIENT_ID` and `LIMBLE_CLIENT_SECRET` in the environment that the connector runs in. The credentials never enter the conversation, so the technician does not paste them into a chat. Write scope is unconfirmed, which means he cannot assume that the connection can change records in Limble. The plugin's `custom-connector` skill handles the addition.